**Extending the approved list to Chat and Cowork**

A support operations manager named Farid approved a single MCP server, `tickets`, for his department. The allowlist works in the Code tab of the Claude desktop app, but agents also add servers to `claude_desktop_config.json` and use them in Chat and Cowork. He wants those checked too.

Setting the managed key `desktopMcpServersListScope` to `"all"` widens the check. His administrator deploys this in `managed-settings.json`:

```json
{
  "allowedMcpServers": [{ "serverName": "tickets" }],
  "desktopMcpServersListScope": "all"
}
```

With `"all"`, the app checks both `allowedMcpServers` and `deniedMcpServers` in local Code tab sessions. It also checks them in Chat and Cowork for servers in `claude_desktop_config.json`, though desktop extensions are not covered. SSH sessions are included in Claude Desktop v7.37095.0 or later. The key itself needs Claude Desktop v6.28899.2 or later.